After porting a ski-resort lift-status agent from C# to Go, a developer finds that most field names carried over untouched while two did not.

The C# and Go SDKs for Claude Managed Agents (beta) agree on `Tools` (the agent's tool configuration), `Name`, and `DefaultConfig.PermissionPolicy` (the permission policy for a toolset, which controls when its tools run). They part ways on how "MCP" is capitalized. C# writes `McpServerName` and `McpServers`. Go writes `MCPServerName` and `MCPServers`, with all three letters in capitals.

For the port, rename `McpServers` to `MCPServers` where the resort's MCP server is declared, and `McpServerName` to `MCPServerName` on the `mcp_toolset` entry. In either language, that server name must match the `Name` of a server in the array.